`ANTHROPIC_API_KEY`, when set, is the exception to how the `ant` CLI's active profile gets used. Signing in with `--profile` makes that profile active, and from then on Anthropic SDK clients and `ant` commands that name no profile use it, unless the environment variable is present. The sign-in prints the name of the profile that was active beforehand. Pass that name to `ant profile activate` to return to it.